**Rolling over a stored conversation while a job is in flight**

A podcast production assistant transcribes episodes with async tools, calls that can report several results. Its chats are Claude API message threads using threshold compaction (beta), and the app starts a new thread whenever a `compaction` block brings a summary. Sometimes a transcription is unfinished at that moment.

Add a check before the rollover. Search your own copy of every message sent on the thread, including the request that reached the trigger, for a call whose latest `tool_result` has `status: "running"`.

If one turns up, don't create the thread yet. Send the full conversation without `thread`, still with the `compact_20260112` edit, keeping the earlier messages and passing the block back after them. Continue that way until a later `compaction` block has a summary and no call is running at it. Start the new thread from that later block.